# A Conversation About a Hill-Climb That Didn't Pay Off

Two engineers discuss a finished `/claude-api hillclimb` run, in which a Claude-powered research assistant was changed round by round and scored on a fixed eval with train and held-out test cases.

**Mira:** The winning round beats baseline on test by a hair. Do we ship it?

**Jon:** The confidence intervals overlap, so the delta is within noise of zero. A paired test over cases that isn't significant would mean the same thing. I'm recommending that we don't merge, and the report will say directly that the score didn't move.

**Mira:** Train improved every round, though.

**Jon:** Test didn't follow it. The two columns diverge round over round, which is the generalization gap widening, and I'm calling that out explicitly.

**Mira:** Then what do I get from the run?

**Jon:** A concrete list of levers nobody has pulled, written up before you have to ask. `effort=medium` looked promising on latency, but I never re-tuned the prompt for it. The `summarize` tool description is still vague. The judge could move to `claude-sonnet-5-6`. I'm also listing ideas that needed a bigger change than our target allowed.

**Mira:** And the eval? It's only on your machine.

**Jon:** We can commit the eval, commit it along with the transcripts, or leave it all out. I'll give you fresh file and size counts, since there are several rounds now. My advice is to commit the eval. When the next model arrives we can take a new baseline without rebuilding it.